# Troubleshooting: `claude -p` ignores allow rules and MCP header helpers

**Symptoms.** A script runs `claude -p` in a repository, and stderr shows `this workspace has not been trusted`, or a `headersHelper not run` line for an MCP server. The project's allow rules have no effect.

**Cause.** The repository was never trusted, and `claude -p` and SDK sessions show no workspace trust dialog. In that state Claude Code leaves the `permissions.allow` rules and `additionalDirectories` in the project's `.claude/settings.json` unused, which produces the first warning. It also declines to run a `headersHelper` set on a server in `.mcp.json`. The server still connects, carrying only its static `headers`, and each affected server gets its own `headersHelper not run` line.

An interactive terminal session where you trusted only a parent folder behaves differently: the trust dialog appears again, and accepting it enables both the rules and the helper.

**Fix.** Mark the folder as trusted by hand. In `~/.claude.json`, set `projects["<path>"].hasTrustDialogAccepted` to `true`. The path is the repository root, or the folder itself when you are outside a repository. Merge this into the existing file:

```json
{
  "projects": {
    "/home/dev/build-tools": {
      "hasTrustDialogAccepted": true
    }
  }
}
```

You don't have to work out the path. The stderr warning about skipped allow rules and the `headersHelper not run` line each contain the exact key, as does the debug log line for a skipped subagent hook or inline MCP server.

**Before you apply it.** A trusted folder's files can run commands on your computer. For a repository you didn't write, first read each `.claude/` folder and `.mcp.json` file, including those in subdirectories.